Every Friday, a developer at a company that makes a surf-forecast app asks teammates in chat how much they leaned on Claude Code that week, then types the guesses into a spreadsheet. The company uses the Claude Platform, so the Claude Code Analytics API can replace that survey. It tracks Claude Code sessions, code changes, and tool usage, and it reports daily metrics for each user: sessions, lines of code, commits, pull requests, tool acceptance, and estimated cost by model.

The API is part of the Admin API and is called with a Console Admin API key, which starts with `sk-ant-admin01-`. An organization admin creates that key on the Admin keys page of the Claude Console, at https://platform.claude.com/keys/admin-keys. This key cannot call the Claude Enterprise Analytics API, a separate API that takes an Analytics API key created in claude.ai.